**Anthropic PHP SDK 0.4.0: models and API features**

Version 0.4.0 of the Anthropic PHP SDK (`anthropic-sdk-php`) shipped on 2025-11-24. It added the Claude Opus 4.5 and Claude Sonnet 4.5 models. Its API additions covered Effort, advanced tool use features, autocompaction, Computer Use v5 and Agent Skills. It also supported context management, including the ability to clear thinking, plus documents in tool results and the `web_fetch_20250910` tool.